The on-demand compaction beta header, with the value `compact-2026-09-04`, is needed in two places on the Claude API. The first is the compaction request, meaning the call that sets `"compaction": {"type": "summarize"}`. The second is each subsequent request whose history includes the `compaction` block, the signed summary that the first call returned. Since that block stays first in the history on later requests, the header continues to be sent for as long as the block is.